With the `Cross-matter context:` flag set to `on` in the practice-level CLAUDE.md, the regulatory-legal plugin from anthropics/claude-for-legal permits reading across matter folders, but only under a condition. The matter-workspace skill says a skill may do so only when the user explicitly asks, for example: "compare our position on liability caps across the last five vendor matters". Even with the flag on, the default is to load only the active matter unless the user requests a cross-matter view.